Some experimental features and new model capabilities can be used before they are part of the standard Claude API. The mechanism that opens this early access is the beta header. A developer who wants to try prebuilt self-hosted workers in Claude Managed Agents, a beta feature for running sessions' tool calls in a self-hosted sandbox, meets this mechanism directly: the required beta header in that case is `managed-agents-2026-04-01`.